**Can a copy of a personal file end up outside Microsoft 365?**

It can in some cases. A copy of certain files and email attachments from a personal Microsoft account may be saved on the computer where Claude is running or in the cloud environment, after Claude requests the original. Not everyone has this yet, since the rollout is gradual. The request passes through Claude's Microsoft 365 connector, which itself fetches data on demand and keeps no cache of file content. Personal accounts connect on Free, Pro, Max, and Ultra plans.